Ten minutes before a call with a supplier, the operations manager of a furniture workshop needs to know whether last month's payment went out and how much money is left in the account. The bookkeeper is away, and the company's financials are held in Digits.

His questions fall within what the Digits plugin for Claude is described as covering. According to its listing in the Claude plugin marketplace, the plugin lets users "Get instant answers about transactions, balances, and financial statements". The supplier payment is a question about a transaction, and the money remaining is a question about a balance. A question about the company's financial statements would belong to the third kind.

The listing ties these answers to a live data feed: the plugin makes the user's Digits financials available to Claude. The manager adds it with "Add to Claude" at claude.com/marketplace/plugins/digits and then asks Claude his questions.